# Decision Guide: Giving the privacy-legal Plugin an Output Folder

During setup of the privacy-legal plugin from Anthropic's claude-for-legal GitHub repository, Part 5 of the cold-start interview ("Outputs and policy document location", about 1 minute) asks where the team's work is stored. The answers decide what the `/policy-monitor` skill can do. That skill detects drift, meaning cases where the team's practice has moved ahead of its written privacy policy.

**Does the team save completed privacy impact assessments (PIAs), data processing agreement (DPA) reviews and triage results somewhere?**

- *Yes.* Give the folder path or shared drive location. `/policy-monitor` crawls that location to look for drift.
- *Yes, but no path is supplied.* The drift sweep then runs only in direct-query mode.
- *Not yet.* Setup can continue. The skill still works in direct-query mode, which answers questions such as "we want to start doing X, does our policy cover it?" The crawl sweep has nothing to scan until the team starts saving outputs.

**Where is the actual privacy policy document?**

Point to the version that gets published or shared with customers. This is a separate question from the output folder, and it serves a different purpose. The folder is where drift is detected, while the policy document has to be read so that edits can be suggested when drift is found.

**Do output files follow a naming convention?**

If they do, state the pattern. The interview offers `PIA_FeatureName_YYYY-MM-DD` as an example. If they do not, the alternative answer is that naming is ad hoc.